`web_search` and `web_fetch` appear as entries of the agent toolset in Claude Managed Agents, and those entries are where web domain restrictions are set. Each one takes either `allowed_domains`, the only hosts the tool can reach, or `blocked_domains`, the hosts it can never reach. A list holds no more than 64 domains, all in ASCII, and domains given to `web_fetch` cannot contain a path. The feature is in Beta in Managed Agents and requires the `managed-agents-2026-04-01` header.